All eight Anthropic client SDKs for the Claude API (Python, TypeScript, C#, Go, Java, PHP, Ruby, and the beta Rust SDK) ship with four built-in capabilities: streaming, retries, error handling, and OpenTelemetry tracing. Each one also offers type safety and an interface that is idiomatic for its own language. These features belong to the whole SDK family, so none of them is limited to a single language.